**Add custom connector: testing an MCP App in Claude**

**Add custom connector** is the option in Claude for connecting a Model Context Protocol server by its URL, and it is how an MCP App (a server's interactive UI) is tested there. Click your profile, go to **Settings**, then **Connectors**, and choose **Add custom connector**. Supply the server's public URL ending in `/mcp`. Custom connectors exist on all Claude plans, with a limit of one on the Free plan.